Preparing a machine to develop a headless Zoom bot means installing a compiler toolchain, cmake, xcb libraries, GLib and curl development packages, and pulseaudio. On CentOS the command is:

```bash
yum install -y cmake gcc gcc-c++ \
    libxcb-devel xcb-util-image xcb-util-keysyms \
    glib2-devel libcurl-devel pulseaudio
```

Ubuntu names more individual packages:

```bash
apt-get install -y build-essential cmake \
    libx11-xcb1 libxcb-xfixes0 libxcb-shape0 libxcb-shm0 \
    libxcb-randr0 libxcb-image0 libxcb-keysyms1 libxcb-xtest0 \
    libglib2.0-dev libcurl4-openssl-dev pulseaudio
```

These are the development dependencies of the Zoom Meeting SDK for Linux, as listed by the Zoom plugin's `meeting-sdk/linux` skill in the anthropics/knowledge-work-plugins repository.